**Claude Desktop sign-in with an identity provider that only accepts `localhost`**

Some identity providers refuse any redirect host other than `localhost`, while Claude Desktop's browser sign-in redirects to `http://127.0.0.1:<port>/callback` by default. From v2.110.0, released on 2026-09-15, the app can use `http://localhost:<port>/callback` instead, and the administrator has to register precisely that URI. Devices on older versions disregard the setting and stay on `127.0.0.1`, so a registration with only `localhost` keeps failing for them until they are updated. The value to set is `redirectHost`, which that release added to `bootstrapOidc`, `inferenceGatewayOidc` and `inferenceVertexWorkforceOidc`.